An agent that produces online courses has an outline-building tool. It fills in the outline immediately, consults its stronger reviewer afterward, and ends up holding two plans that disagree.

The order needs reversing. With the advisor tool on the Claude API (type `advisor_20260301`, beta header `advisor-tool-2026-03-01`), the executor model doing the work receives a plan from a higher-intelligence advisor model. Where an agent also exposes planner-like tools, a todo list tool being one example, the executor should be prompted to call the advisor first so that its plan funnels into them.

Anthropic's suggested system prompt for coding tasks reinforces calling early, but the sentence that points at specific planner tools is the developer's to write. For a custom tool named `build_outline`, it could read:

```text
Call advisor before using build_outline, and base the outline on the advisor's plan.
```